In a travel-expense app with many customers, one user notices that Claude uploaded a file without asking her. A different user had approved the identical upload on the same page earlier, and the server shared one approval function across everyone.

With the beta browser toolset in Anthropic's Python and TypeScript SDKs, the `confirm` callable approves or refuses each call, and a callable that remembers approvals holds state. Build it with a factory, `make_confirm()` (TypeScript: `makeConfirm()`), so that each invocation returns a callable with no approvals:

```python
def make_confirm():
    granted = set()  # empty on every invocation

    def confirm(context):
        ...  # ask, record approvals in granted, return True or False

    return confirm
```

Call the factory once for each toolset by passing `confirm=make_confirm()` when you construct the driver, and give each user their own toolset. One person's approvals then stay with that person's browser toolset.